**Archived values on a tag key that accepts any value**

Even a tag key that is open to any value has an exception: values archived on its list can't be given to a Claude project that doesn't already carry them. Projects holding such a value may keep it, while every other project needs a different value. An attempt to assign one through Update Project Tags, part of the beta Admin API for eligible Claude Enterprise organizations, fails with HTTP 400 and the code `tag_value_archived`.